An approval bot at a robotics lab marks a plugin "clean" unless its scan says it failed. Plugins still being scanned, and plugins with no verdict, have been marked clean as well. The Claude Enterprise Plugins API splits a scan result across two fields of `content_scan`. First, `status` is `processing` while the scan runs, `completed` when it is done, or `errored` when no result can be reported. Second, `assessment` is set only when `status` is `completed`, and is `null` otherwise. Its values are `pass` (nothing found), `warn` (something found that does not block use, or a failed scan that was allowed in claude.ai), `fail` (something found that blocks use), and `unknown` (no verdict). The bot should call a plugin clean only on `completed` plus `pass`, and remember that `warn` can stand for an allowed failure.